Adoption monitoring and ROI justification are two purposes that the Claude Code Analytics API serves. For adoption monitoring, this Admin API endpoint helps identify which teams and users get the most value from Claude Code. For ROI (return on investment) justification, it supplies concrete metrics, such as session counts, commits, pull requests, and estimated cost, that support justifying Claude Code internally and expanding its use.